**Q: Can we just copy our departments over as Claude Enterprise groups and be done with it? Seems like the easiest route.**

Yes, if your controls only need to vary by department rather than by risk. This is the pattern of mirroring your company's org chart: one Claude group per department or team, with all later controls landing on department lines. It's convenient because that shape typically already exists in your identity provider. The limitation appears when a risk boundary cuts across departments. In that case Claude Enterprise has no group to attach the tighter control to until you add one. The alternatives are tiering groups by risk or a hybrid of department groups plus a dedicated carved-out group.